Quick questions work fine through a fintech team's relay server, but hard ones die partway through, when Claude pauses for a long time to think. The relay's author had filtered out small, seemingly empty stream events to reduce noise.

Those events keep the response alive. Claude Code aborts a streaming response once no bytes reach it for longer than its streaming idle timeout. During a long thinking pause, the upstream's server-sent event (SSE) `ping` events can be the only bytes on the stream, so an LLM gateway that strips or buffers them can trip the timeout mid-response. The author should forward `ping` events as they arrive.

A gateway that translates from an upstream without pings, such as Amazon Bedrock's binary event stream, has the same gap. It has nothing to forward during the pause, so it must emit its own `ping` events.